Omar, a student building a mail helper for his university club, wants alerts for one sender only. His first version pinged him for every message that arrived, and he could not find a sender or subject setting to narrow it.

In the listener examples of the email-agent demo (anthropics/claude-agent-sdk-demos), filtering belongs in the handler function. A listener is a TypeScript file with two exports. The `config` names the event to listen for, such as `email_received`, and has no filter field. The `handler` inspects fields such as `email.from` or a lowercased `email.subject` and returns early when the email doesn't match:

```typescript
export async function handler(email: Email, context: ListenerContext): Promise<void> {
  if (!email.from.includes("boss@company.com")) return;

  const subject = email.subject.toLowerCase();
  if (!subject.includes("urgent") && !subject.includes("asap")) return;

  await context.notify(`Urgent email: ${email.subject}`, { priority: "high" });
}
```

Omar puts his club president's address in the first check, and mail from other senders exits before reaching `context.notify`.